# How to build a request that lists an agent's versions

A developer working with the beta Agents endpoints of the Claude API can list the versions of a particular agent by calling the endpoint named List Agent Versions. Assembling the request line takes three steps.

1. **Identify the agent.** The endpoint works on one agent at a time, and that agent is selected by its identifier, which the API reference calls `agent_id`.

2. **Fill in the path.** Start from the template `/v1/agents/{agent_id}/versions` and replace `{agent_id}`, including the curly braces, with the agent's identifier. The segments on either side stay as written: `/v1/agents/` comes before the identifier and `/versions` comes after it.

3. **Use the GET method.** List Agent Versions is a GET request.

Put together, the method and path template read:

```
GET /v1/agents/{agent_id}/versions
```

What this request lists is the set of versions belonging to the agent whose identifier was placed in the path. To see the versions of another agent, repeat the steps with that agent's `agent_id`.

The documentation for this call is the page titled "Versions" in the beta Agents part of the Claude API reference, found at `https://platform.claude.com/docs/en/api/beta/agents/versions`. That page refers readers to an Amazon Bedrock version of the page as well.